**Hi! I'm wiring up Zoom meetings in a React Native app for Android, and I'd kind of assumed the wrapper leaves out the native flags for joining or starting a meeting. Did I get that wrong?**

That assumption is mistaken. According to the Android setup notes in the React Native Meeting SDK skill of the partner-built Zoom plugin (GitHub repository anthropics/knowledge-work-plugins), the React Native wrapper for the Zoom Meeting SDK maps many `JoinMeetingOptions` and `StartMeetingOptions` flags.

The notes say "many" flags and do not list which ones, so confirm that a particular flag you need is among those mapped. This mapping is recorded as an observed setup detail, and the notes advise always verifying against your app's React Native/Gradle/Kotlin compatibility matrix.